**Q: I assumed that once Claude saves something to Mem0, it's write-once: the memory just sits there and can't be changed. Is that right?**

No. With the Mem0 plugin from the Claude marketplace connected, Claude can do three things with memories after storing them: search them, update them, or forget them as new information comes in. The kinds of information that the Mem0 listing names for storage are user preferences, project context and conversation history. Suppose a user tells Claude a preference and later changes their mind. Claude can revise the stored preference or forget it altogether. Among Mem0's tools are `search_memories`, `update_memory` and `delete_memory`, alongside `add_memory`.